**Q: We want to manage skills from a Rust service. What does Anthropic's SDK give us for that?**

The Anthropic Rust SDK exposes four methods on `client.skills()`. Two of them return a `Skill` when awaited: `create(SkillCreateParams)`, which sends `POST /v1/skills`, and `retrieve(SkillRetrieveParams)`, which sends `GET /v1/skills/{skill_id}`. To enumerate skills, `list(SkillListParams)` sends `GET /v1/skills` and returns a `Page<Skill>`. To remove one, `delete(SkillDeleteParams)` sends `DELETE /v1/skills/{skill_id}` and returns a `DeletedSkill`. Versions of a skill are handled separately, through the nested accessor `client.skills().versions()`.